Extended thinking is a deprecated Claude API setting for earlier Claude models. It fixes a thinking budget in tokens through `budget_tokens`, sent with `thinking.type` set to `"enabled"`. Claude Opus 4.6 and Claude Sonnet 4.6 still serve these requests, while Claude 4.7 and later models answer with a 400 error. This Python SDK call sets a budget of 10,000 tokens:

```python
client = anthropic.Anthropic()

response = client.messages.create(
    model="claude-sonnet-4-6",
    max_tokens=16000,
    thinking={"type": "enabled", "budget_tokens": 10000},
    messages=[{"role": "user", "content": "What is 8% tax on $75?"}],
)
```